If you already mount private GitHub repositories on Claude Managed Agents (beta) sessions, loading their skills adds no new authentication method. You supply a personal access token just as for any other mount, making sure that it can access the repository holding the `.claude/skills` directory. The token goes in the `github_repository` resource, in the field that the Python SDK names `authorization_token`. Below, `agent` and `environment` already exist.

```python
session = client.beta.sessions.create(
    agent=agent.id,
    environment_id=environment.id,
    resources=[
        {
            "type": "github_repository",
            "url": "https://github.com/org/private-repo",
            "authorization_token": "ghp_your_github_token",
        },
    ],
)
```